**Commit message: add console tracing before the Anthropic PHP client is used**

*Summary:* register OpenTelemetry globally at startup so that Claude API calls made through the Anthropic PHP SDK print their spans to the console.

```php
use Anthropic\Client;
use OpenTelemetry\API\Trace\Propagation\TraceContextPropagator;
use OpenTelemetry\SDK\Sdk;
use OpenTelemetry\SDK\Trace\SpanExporter\ConsoleSpanExporterFactory;
use OpenTelemetry\SDK\Trace\SpanProcessor\SimpleSpanProcessor;
use OpenTelemetry\SDK\Trace\TracerProvider;

$tracerProvider = new TracerProvider(
    new SimpleSpanProcessor((new ConsoleSpanExporterFactory())->create()),
);
Sdk::builder()
    ->setTracerProvider($tracerProvider)
    ->setPropagator(TraceContextPropagator::getInstance())
    ->buildAndRegisterGlobal();

$client = new Client();
```

*Placement.* The block runs ahead of the first SDK call that we want traced, because the provider must be registered by then. The final link in the builder chain, `buildAndRegisterGlobal()`, performs the global registration.

*Console output.* Read the provider expression from the inside out. The factory's `create()` returns the exporter, the exporter goes into `SimpleSpanProcessor`, and the processor goes into `TracerProvider`.

*Why `setPropagator()` is there.* A propagator writes trace context into request headers. When OpenTelemetry for PHP is assembled in code, as it is here, it registers none by itself, so the chain supplies `TraceContextPropagator::getInstance()` next to the provider.

*Why the client takes no arguments.* With the provider registered globally, `new Client()` stays bare. A client that has to use one particular provider would receive it as `tracerProvider` in the `openTelemetry` option instead.

*Imports.* The propagator comes from the API side, `OpenTelemetry\API\Trace\Propagation`. The builder, provider, processor and exporter factory all come from `OpenTelemetry\SDK`. Later code that opens its own spans will also import `OpenTelemetry\API\Globals`.